# Reference card: four settings used after a rollback

These names appear when you finish a rollback of self-hosted Claude Managed Agents and put back the idle cleanup limit, the idle time after which a session's `/workspace` files are deleted.

| Name | Platform | Where it is set |
| --- | --- | --- |
| `dispatcher.retentionDays` | Kubernetes | Sandbox values files |
| `CMA_SANDBOX_WORKSPACE_KEEP` | Docker Compose | `.env` |
| `COMPOSE_FILE` | Docker Compose | Terminal |
| `COMPOSE_PROJECT_NAME` | Docker Compose | Terminal |

**`dispatcher.retentionDays`** holds the limit on Kubernetes. Edit the sandbox values files of the release that is running and enter the values recorded before the rollback. The edit takes effect when you run the sandbox chart's `helm upgrade` from that release's archive, once for each environment.

**`CMA_SANDBOX_WORKSPACE_KEEP`** holds the limit on Docker Compose. In the running release's `.env`, return it to the value that you recorded. If the line exists only because you added it for the rollback, delete it.

For both settings, keep cleanup off while you run 0.17.x or earlier, and until your usual idle limit has passed since any restore. Copy wanted session files before you apply the limit, because sessions beyond it can lose their files within minutes.

**`COMPOSE_FILE`** matters when the stack uses extra Compose files. Name all of them, without leaving out `docker-compose.yml` or an existing `docker-compose.override.yml`:

```bash
export COMPOSE_FILE=docker-compose.yml:docker-compose.egress.yml
```

**`COMPOSE_PROJECT_NAME`** matters when the stack has a custom project name. Export that name in the same terminal that runs your Compose commands.